**`capabilities.experimental['claude/channel']`**

`capabilities.experimental['claude/channel']` is the required field that makes an MCP server a Claude Code channel (research preview). It is set in the `Server` constructor, its value is always `{}`, and its presence registers the notification listener. In TypeScript:

```ts
import { Server } from '@modelcontextprotocol/sdk/server/index.js'

const mcp = new Server(
  { name: 'webhook', version: '0.0.1' },
  { capabilities: { experimental: { 'claude/channel': {} } } },
)
```

This key and `capabilities.experimental['claude/channel/permission']` are the channel-specific additions. The `instructions` and `capabilities.tools` fields are standard MCP.